Staff at a university library review the answers that their Claude-based help desk bot gives students. For each one they search the FAQ by hand to work out which article it drew on, and the developer wants that shown with the answer.

Grounding Claude in a knowledge base supplied in the prompt can be combined with a fixed response format that has a slot for the entry used. After listing the entries and telling Claude to check them first, the prompt adds:

```text
Respond in this format:

<response>
  <kb_entry>Knowledge base entry used</kb_entry>
  <answer>Your response</answer>
</response>
```

In Anthropic's IT support example, Claude's sample reply filled `<kb_entry>` with the entry's ID and title, such as "1: Reset Active Directory password", and put the steps in `<answer>`. The library's interface could display the `<kb_entry>` text beside each answer for reviewers.